Terraform has nothing to compare a rotated vault secret against. With the Anthropic Terraform provider, which is in beta, the secret arguments of `anthropic_beta_vault_credential` are write-only, so the old value isn't in state, and the API won't hand a secret back. Editing only the secret therefore goes unnoticed. Signal the rotation yourself by making two edits: provide the new secret, and change the matching `_wo_version` argument. For a secret passed in `token_wo`, the argument to change is `token_wo_version`.